**Handoff memo: known pitfalls in our nightly job's federated login**

The nightly job reaches the Claude API with Workload Identity Federation (WIF): the Anthropic SDK exchanges the CI system's JWT for a short-lived token under a federation rule. These notes cover what has gone wrong before.

**The workspace variable must stay.** Our rule is enabled for more than one workspace, so an exchange without `workspace_id` is denied with `401 authentication_error`, and the Claude Console's authentication history lists the reason `workspace_id_required`. A rule enabled for all workspaces has the same requirement.

```bash
export ANTHROPIC_WORKSPACE_ID="wrkspc_..."
```

On a raw request, the `workspace_id` body field does this job. Steps that use the `ant` CLI need `workspace_id` in a federation profile, with `ANTHROPIC_PROFILE` set to the profile's name.

**Watch for secrets that expand to nothing.** A template once exported a credential variable as an empty string. Empty values can win their precedence slot, and authentication failed with an empty credential. Use `unset VAR`; writing `VAR=""` is what caused the failure.

**Recheck the issuer after any edit.** Someone added a trailing slash to `issuer_url`, and exchanges returned `401 authentication_error`, since the JWT's `iss` claim has to equal that value exactly, scheme included. Print the claim and compare byte for byte:

```bash
jq -rR 'split(".")[1] | gsub("-";"+") | gsub("_";"/") | @base64d | fromjson | .iss' <<< "$JWT"
```

**A 403 is a different problem.** When the exchange works but a Claude API request comes back `403`, the token was minted with a scope that does not cover that endpoint. Look at `oauth_scope` on the federation rule.